**Microsoft Foundry support and related client options in anthropic-sdk-java**

Using Anthropic models on Microsoft Foundry from Java became possible through the official client on 2026-01-29. The release responsible also let developers configure the dispatcher executor service, gave `HttpRequest` a `url()` method, and made the client send a header named `X-Stainless-Kotlin-Version`. All four client features belong to version 2.12.0 of Anthropic's Java SDK.